A teacher opening the guide for a formative math check meets context before questions. Below the heading sits a meta block of facts about the standard, followed by a Focus callout and then one headed "Progression & coherence context". Only after those do the items appear, each paired with a "Correct answer & interpretation guide", and the last element is a summary box called "What to look for across responses". That sequence is the teacher-facing template defined by Anthropic's `k12-check-for-understanding` skill in the `anthropics/k12-teacher-skills` GitHub repository.